An online-course company already wraps Playwright in its own class and wants Claude to steer it. Its developer has written the open-page, capture and click actions and wonders what's missing. With the browser toolset class on Claude Platform (beta, Python and TypeScript SDKs), the code that operates the browser is a driver, and every driver needs a state report: `_browser_state`, or `browserState` in TypeScript. It returns the open tabs and what changed. A small driver, `MyBrowser`, implements it alongside `navigate`, `screenshot` and `left_click`, over `backend`, your own automation wrapper. In Python:

```python
class MyBrowser(BetaAbstractBrowserToolset20260801):
    def __init__(self, backend, **options):
        super().__init__(**options)
        self.backend = backend

    def _browser_state(self, context: BetaToolsetCallContext) -> BetaBrowserState:
        return BetaBrowserState(
            tabs=[
                BetaBrowserStateTabEntryParam(
                    tab_id=tab.id,
                    title=tab.title,
                    url=tab.url,
                    active=tab.id == self.backend.active,
                )
                for tab in self.backend.tabs()
            ],
            state_changes=self.backend.drain_changes(),
        )
```

The three action methods are omitted here.